**Review notes: bug reports routed to the authors of Claude Code extensions**

A platform team maintains two mods (code that hooks into Claude Code events) and one MCP server (a server that provides tools to Claude Code). A reviewer went through three user reports and left these comments.

**Report 1: `the hooks worker was lost with <mod>'s <event> hook in flight`.**
Assign this to the owner of the mod that the message names, since that mod is what needs repair. The owner should check whether the mod crashed the hooks worker, which is one possible cause. The event name in the message shows which hook was in flight.

**Report 2: an error containing `dispatches in a row for fills by <mods>`.**
Both of our mods are listed, and both fill the prompt box. They have to change so that they fill it at most eight times in a row. Please hold the merge until the authors show that a ninth consecutive fill cannot occur.

**Report 3: `The server's response is not a valid MCP response, so it was not read`.**
The user was right to send this to us, because Claude Code's guidance for this error is to report it to the MCP server's author. Our reply should include the other half of that guidance: Claude Code did not read the response, so the user needs to check whether the request ran before trying it again. On our side, the server's owner should find out which response was not valid MCP.